A 20% lower base price per token is available to users of the legacy Claude Fable 5.1 without giving up its 1M context window or 128K max output. Input drops from $10 to $8 per million tokens, and output from $50 to $40. Always-on adaptive thinking, the `high` default effort and the June 2026 knowledge cutoff all carry over. The model offering this is Claude Fable 5.2, the current Fable model.